The multi-stage interactive workflow template in Anthropic's plugin-dev command-development skill is a Claude Code slash command that adapts to its user's answers across four stages. Stage 1 asks about deployment basics with the AskUserQuestion tool. Stage 2 is conditional. Stage 3 shows a summary and asks for confirmation, and Stage 4 executes setup from the confirmed configuration. The conditional stage reads:

```markdown
If user selected "Advanced" deployment in Stage 1:

Use AskUserQuestion to ask about:
- Load balancing strategy
- Caching configuration
- Security hardening options

If user selected "Simple" deployment:
- Skip advanced questions
- Use sensible defaults
```